Noah, a product manager, uses a planning plugin that syncs to Claude Code from claude.ai. In his terminal, Claude Code reports the synced copy as not loaded, although a plugin with that name is clearly running.

Earlier, Noah had installed a plugin with the same manifest name from a marketplace, a catalog of plugins. In a terminal session, a plugin synced from claude.ai has the lowest precedence among same-named plugins. Whenever an enabled plugin from another origin shares the name, such as a marketplace install, a skills-directory plugin under `~/.claude/skills/` or `.claude/skills/`, or a `--plugin-dir` plugin, Claude Code loads that one and reports the synced copy as not loaded.

To use the claude.ai copy, Noah disables his own copy. If he does so outside the `/plugin` panel, he then runs `/reload-plugins` or starts a new session.